**Experienced Entra admin here. For repeated Claude for Intune sign-outs, is there a log that shows whether it's a consent problem or a policy problem?**

Use the non-interactive sign-in log. In the Microsoft Entra admin center, go to "Sign-in logs," then "User sign-ins (non-interactive)," and filter by the application "Claude for Intune (Public)." Look for entries against the resource "Microsoft Mobile Application Management." A failed entry for that resource points toward admin consent or a Conditional Access policy. When every entry shows success, turn your attention to the Intune app-protection policy instead, since having no policy apply to the employee is the most common reason Claude for Intune signs someone out right after sign-in.